**Q: How did Anthropic say to get started with the Claude Code sandboxing features when it announced them?**

Anthropic's October 8, 2025 article gave a starting point for each of its two features. For the sandboxed bash tool, which lets Claude run commands within limits that the user sets, it told users to run this command and to check the docs on how to configure the sandbox:

```
claude --sandbox
```

For Claude Code on the web, which runs each Claude Code session in an isolated sandbox in the cloud, the article told users to go to claude.com/code to try it out.